The output template of the Common Room plugin's weekly-prep-brief skill gives each meeting the same structure. An entry lists the attendees and the meeting type (Discovery, QBR, Renewal, Expansion, etc.), saying so if the type was inferred. Next come a Company Snapshot of 4–5 bullets, Attendee Profiles of 2–3 bullets per person, and Top Signals This Week with the 2–3 most relevant signals. This Week's News appears if notable news was found. Recommended Objectives closes the entry in 1–2 sentences.